**Q: How does my Python code tell a Claude response that wants a tool run from a normal chat reply?**

Look at the `type` of the content blocks. A Claude Messages API response has a `content` list, and a tool call appears there as a `tool_use` block. The chatbot in Anthropic's customer support agent guide checks the last block in the list:

```python
if response.content[-1].type == "tool_use":
    tool_use = response.content[-1]
    func_name = tool_use.name
    func_params = tool_use.input
    tool_use_id = tool_use.id
```

Three fields come from that block. `name` identifies the tool, `input` holds the arguments Claude specified, and `id` identifies this call, which you need when returning the result. When the last block is another type, the chatbot skips tool handling and looks for a text block to return.